With a strong Claude tier passing at medium effort on a hard geometry-solver eval, the team lines up the next tier down at medium and high, reasoning that low effort is hopeless there. The model × effort walk orders it differently. Once a passing cell (a tier and effort pairing) is promoted to incumbent, the walk steps down a tier and enters only cells projected to cost less than the incumbent. In the replay of a measured frontier-hard migration, that meant probing the mid tier's low-effort cell first. The real program never ran that cell, although it was projected cheaper than the cells it did run. The team should project the low cell's cost from a low-effort token profile, run it, and step right to medium only on a fail.